An error row in `errors.jsonl`, the sidecar where a Claude app eval logs attempts that failed without a scorable output, should include the attempt's `model` and `usage` whenever the model call completed. That `usage` belongs in any spend accounting for the eval, because money billed for a failed attempt has still been spent.